**Status updates with the Linear plugin**

The Linear plugin lets Claude Code change the status of an issue in the Linear tracker when the user asks in plain language. The plugin's listing in the Claude plugin marketplace gives this example: "update the status of issue ABC-123 to In Progress". In that prompt, ABC-123 is a sample issue ID and In Progress is the status being requested.